Priya leads a four-person team that ships a booking app for dental clinics. Twice this year a tester found a security hole the day before release, and she wonders whether a machine could catch such mistakes earlier so that she can cancel the weekly peer review meeting.

Claude Code includes automated security review features built for the first half of that wish: they help developers identify vulnerabilities and fix them before the code reaches production. Her developers can run the `/security-review` command in a Claude Code session, and a GitHub action can review each pull request.

The meeting should stay on the calendar, though. Automated reviews in Claude Code find many common vulnerabilities, and they are meant to complement a team's existing security practices and manual code reviews, not to replace them.